"How Anthropic teams use Claude Code" is a post on the claude.com blog, at https://claude.com/blog/how-anthropic-teams-use-claude-code. It describes real workflows from Anthropic's engineering, product, design, and data teams. Three deep-dive posts accompany it, on legal, marketing, and cybersecurity. The post is one of the published resources whose patterns underlie the copy-paste prompts in the Claude Code prompt library.